**Why default AKS Entra tokens pass the wizard's lifetime limit**

A pod on Azure Kubernetes Service (AKS) using Entra Workload Identity obtains its Microsoft Entra token through a `client_credentials` grant, and by default that token spans 60 to 90 minutes between `iat` and `exp`. Even the 90-minute end fits within 7,500 seconds, slightly more than 2 hours. That figure is what the **Microsoft Entra** tile of the Claude Console's **Connect workload** wizard writes on the new federation issuer, the record that registers the tenant for Claude API token exchange. The field holding the value `7500` is `max_jwt_lifetime_seconds`.